Collecting or sharing user information or other personal data triggers extra duties for a developer submitting an MCP server, plugin, app, Skill folder, or other software to an Anthropic directory, whether the developer or the software does the collecting or sharing. The developer supplies a privacy policy for the software and follows it, supplies any third-party privacy policies that apply, and makes sure all of them tell users clearly and accurately what the developer and third parties collect, use, and share. This requirement is part of the Anthropic Software Directory Terms.